Consistent brand communication in automated support can be set up with detailed brand instructions in place of a one-word preset such as "friendly" or "supportive." The mechanism is a customizable persona, through which Claude understands and keeps a company's voice. Anthropic's case study counts this among the reasons Claude stood out to Kodif, the support automation company whose CEO also credited Claude 3.5 Sonnet with the best accuracy.